A bookkeeping app sends receipts to Anthropic's storage for Claude to read. To save disk space, the developer plans to discard the local copies and add a "get original" button that fetches each receipt back from Anthropic on demand.

The Claude Files API does not support that button. Files that a developer uploads have `downloadable` set to `false` in their file object and cannot be downloaded. Only files created by skills or the code execution tool can be downloaded.

The app therefore needs to keep its own copy of each receipt and serve the button from there. The uploaded version remains useful for Messages requests through its `file_id`, the unique ID returned at upload. A spending chart that the code execution tool creates is a different case: the app can download that output through the Files API and show it to the customer.